**Logging the shell commands Claude Code spawns**

*Q: Can I route every command Claude Code launches through my own logger? And is it really every command?*

A: Use `CLAUDE_CODE_SHELL_PREFIX`, a command prefix intended for jobs such as logging or auditing:

```bash
export CLAUDE_CODE_SHELL_PREFIX="/path/to/logger.sh"
claude
```

The prefix wraps four kinds of shell command that Claude Code spawns: Bash tool calls, hook commands, status line commands, and the startup commands of stdio MCP servers. It isn't quite everything, though. PowerShell hooks and exec-form hooks run without the prefix, so your logger won't see those. Your wrapper gets the command line as a single argument in `$1` and has to re-evaluate it with a shell, for example `exec bash -c "$1"`.